# Atlassian Document Format in Jira Cloud

In version 3 of the Jira Cloud REST API, an issue's `description` and its comment bodies are written in Atlassian Document Format (ADF), a JSON tree. The Jira API reference in the jira-api skill, part of the jira plugin in Anthropic's claude-tag-plugins repository, lays out its structure.

The root is a `doc` node with `version` 1 and a `content` array. Block nodes such as `paragraph` contain `text` nodes, and formatting is attached to a text node through its `marks`:

```json
{"type": "doc", "version": 1, "content": [
  {"type": "paragraph", "content": [
    {"type": "text", "text": "Plain text "},
    {"type": "text", "text": "bold", "marks": [{"type": "strong"}]}
  ]}
]}
```

Common block nodes are `paragraph`, `heading` (attrs `{level:1..6}`), `bulletList`, `orderedList`, `listItem`, `codeBlock`, `blockquote`, `rule`, `table`/`tableRow`/`tableCell`, `mediaSingle` and `panel`. A panel's `panelType` is `info`, `note`, `warning`, `error` or `success`. The inline marks are `strong`, `em`, `code`, `strike`, `underline`, `link` and `textColor`. A user is mentioned with a dedicated node, `{"type":"mention","attrs":{"id":"<accountId>"}}`, where `accountId` is the identifier that Jira Cloud uses for users.

Comments show the format in use. `POST /rest/api/3/issue/{keyOrId}/comment` adds one with a body such as `{"body":<ADF>, "visibility":{"type":"role","value":"Developers"}}`. A `GET` on the same path lists comments in pages under `.comments`, accepts `orderBy` of `created` or `-created`, and accepts `expand=renderedBody`. A single comment is read, changed or removed with `GET/PUT/DELETE /rest/api/3/issue/{keyOrId}/comment/{id}`, and `POST /rest/api/3/comment/list` fetches several by ID with `{"ids":[...]}`.

There are two ways to turn ADF into something a person can read. One is to request `expand=renderedFields`, which returns HTML. The other is to walk the tree and concatenate the `text` nodes.